The Notion MCP connector (`https://mcp.notion.com/mcp`) serves as the "discovery backbone" of Brand Voice, Tribe AI's plugin for Claude Cowork. It federates across connected Google Drive, SharePoint, OneDrive, Slack and Jira, so discovery can reach those services through Notion. It also stores the guidelines that the plugin outputs. Because of this federation, the README recommends Notion as the platform to connect.